**Q: Claude's structured outputs are listed as "qualified" for zero data retention. Qualified how? And since I also set `strict: true` on some tools, is that a separate story?**

For zero data retention (ZDR), structured outputs with a raw JSON schema are eligible with qualifications. Your prompts aren't stored, and neither are Claude's outputs. The one thing kept is the JSON schema, which is cached for up to 24 hours since it was last used. Restrictions also apply to Covered Models.

Strict tool use, meaning `strict: true` on a tool definition, is the same story. It runs on the same grammar pipeline as structured outputs, so the same terms cover it: prompts and outputs aren't stored, the schema is cached for up to 24 hours after last use, and the Covered Models restrictions apply.